**`pending` is almost always 0 on my Managed Agents queue. Is it broken?**

*I assumed `pending` in the self-hosted work stats meant sessions currently being processed. My workers are busy, yet it reads 0 nearly all the time.*

That reading is normal, because `pending` doesn't track work in progress. In the self-hosted Claude Managed Agents (beta) response from `GET /v1/environments/{environment_id}/work/stats`, it counts items that a worker has claimed but not yet acknowledged. The worker helpers acknowledge every item before they start processing it, so the value hovers near zero in normal operation.

The field is useful as a stall detector. Alert when it stays non-zero for a sustained period, which points to a worker stuck between claiming and acknowledging. Go and C# name it `Pending`.